# Two logs, two questions: `tunnel-client` and `mcp-proxy`

The gateway pods of a Claude Enterprise MCP tunnel on Kubernetes write two logs that answer different questions. An MCP tunnel lets members reach an organization's MCP servers through custom connectors in claude.ai. The commands below run in bash or zsh against an install in the `mcp-tunnel` namespace.

**Did Anthropic accept the connect token?** The `tunnel-client` log answers this, together with the pod list:

```bash
kubectl -n mcp-tunnel get pods -l app.kubernetes.io/component=gateway
kubectl -n mcp-tunnel logs -l app.kubernetes.io/component=gateway -c tunnel-client --prefix --tail=-1 |
  grep -E "relay authenticated|at capacity"
```

Acceptance is logged as `relay authenticated`. The expected output has three parts: `2/2` under `READY` for every pod, your route names on the `relay authenticated` lines, and no line that says `at capacity`.

**Did a request reach the MCP server?** The log of `mcp-proxy`, the stack's proxy, answers this after Claude calls a connector's tool. The command looks back 2 minutes, so it has to run within 2 minutes of the call:

```bash
kubectl -n mcp-tunnel logs -l app.kubernetes.io/component=gateway \
  -c mcp-proxy --prefix --tail=-1 --since=2m | grep "request completed"
```

The relevant line carries the connector's hostname in `request_host` and the MCP server's response in `status`. A `200` or `202` at the time of the request means that the tunnel works. A `401` before sign-in is normal. Any other status for the call, or no line at all, means that you need to find where the request failed.

The first check cannot replace the second. Ready pods and an accepted token leave the tunnel domain and the certificate untested, and only a real tool call proves that both are correct.